**Q: Can I check that my MCP client works before bringing Claude into it? I'm following the Claude Academy course "Introduction to Model Context Protocol" and would like to debug one piece at a time.**

Yes. The Python client file, `mcp_client.py`, has a simple test harness at the bottom. Make it call `list_tools()` and print the result:

```python
async with MCPClient(
    command="uv", args=["run", "mcp_server.py"]
) as client:
    result = await client.list_tools()
    print(result)
```

Then run the file directly:

```
uv run mcp_client.py
```

That connects to your Model Context Protocol (MCP) server and prints the tools it makes available. A working client shows your tool definitions in the output, including each tool's description and input schema.